**My understanding is that Lorikeet's agents mostly point customers toward self-service. Is that a fair summary?**

No, Lorikeet describes its agents as going beyond that. In its plugin listing in the Claude marketplace, Lorikeet says that its AI agents are built on a unique architecture that focuses on two things: flexibility, and the ability to take actions to solve customers' problems in the most challenging circumstances. The company draws the contrast directly, writing that the agents take those actions and do "not just tell them to self serve". This is Lorikeet's own characterization of its architecture, including the word "unique".